# Annotated configuration: sign-in with no server API key

The fragment below comes from the YAML settings file of a self-hosted Claude Managed Agents server whose callers authenticate with OpenID Connect tokens.

```yaml
auth:
  refuse_server_api_key: true          # A
  issuers:
    - name: company
      issuer_url: https://id.example.com
      audiences: [managed-agents]
      subject_claim: employee_id
      stable_subject: true             # B
      roles:                           # C
        - group: agents-admins
          role: admin
        - group: "squad-*"
          role: developer
        - group: "site-??"
          role: user
      login_client_id: agents-cli      # D
      login_scopes: [openid, groups]   # E
```

**A.** The server API key stops working on all routes, and so does each admin CLI command that takes it. This switch defaults to `false`, lives only in the file, and requires one or more issuers.

**B.** Because `employee_id` is neither `sub` nor `oid`, this field applies. The operator is vouching that the provider never alters a person's `employee_id` and never hands it to another person, and the server does not verify the claim. Left at the default `false`, agent tokens (the tokens from the agent identity feature) would be issued without `actor_sub` and `actor_iss`.

**C.** Each pair maps a group to `admin`, `developer` or `user`. `agents-admins` must match exactly. `squad-*` matches any run of characters after the hyphen, and `site-??` matches two characters, one for each `?`. Someone in both `squad-maps` and `site-01` becomes a `developer`, because the highest matching role is used.

**D.** Terminal login uses the application with this client ID. If a second issuer is added later, it cannot set the field as well.

**E.** These are the scopes that the login requests, replacing the default `[openid]`. `groups` is an example value. The field depends on `login_client_id` being set.